An omitted `effort` is handled specially when a Claude Managed Agents agent update (`POST /v1/agents/{id}`) supplies a `model` object. `effort` is the model's effort level: `low`, `medium`, `high`, `xhigh` or `max`. With the model `id` unchanged, the stored level is left alone. With a different `id`, it resets to the new model's default. No other field inside `model` gets this treatment; the others, such as `inference_geo`, are replaced along with the object.